**Q: I'm new to quality work. Why would our plant systems show different times for the same breakdown?**

Each system tends to record time its own way. The time-alignment reference of the `root-cause-capa` skill, in the Claude for Manufacturing plugin, says four systems recording one event will disagree about when it happened:

- The historian often records UTC, is often zone-naive (no timezone attached) and samples at high frequency.
- The MES (manufacturing execution system) usually records local plant time, attributed to a shift rather than a clock.
- The ERP (enterprise resource planning system) records local time, but posts at transaction time rather than event time.
- The maintenance system records whenever the technician got round to entering it, which may be hours later or the next morning.